**A rule meant for top-level documents that fires on every note**

Owen, a technical writer, wanted formatting instructions for just the README and changelog at the top of his repository. He scoped them with `*.md`, and now they turn up for every nested markdown draft too.

The `paths` field of a Claude Code rule in `.claude/rules/` takes glob patterns measured from a base directory, which for a project rule is the directory holding its `.claude` folder. There, `*.md` matches `.md` files anywhere under the base, just as `**/*.ts` matches `.ts` files at any depth. A leading slash narrows it:

```markdown
---
paths:
  - "/*.md"
---
```

`/*.md` covers only `.md` files sitting directly in the base directory, not in subfolders. Two other shapes are handy. `src/**/*` takes in all files under `src/`, while `src/components/*.tsx` matches `.tsx` files directly in `src/components/` and ignores its subfolders.